The admin console of a language-exam generator reads backlog numbers without trouble. Its new page for browsing individual jobs, built so that staff can pick one to halt, gets refused with the very same key.

The two calls follow different rules in self-hosted Claude Managed Agents (beta, header `managed-agents-2026-04-01`). Queue statistics and the stop endpoint accept either the organization API key or the environment key. List Work Items, the endpoint that reveals a work item's ID, rejects the organization API key. It needs the environment key, sent in this header:

```
Authorization: Bearer $ANTHROPIC_ENVIRONMENT_KEY
```

The console should list items with the environment key, then pass the chosen ID as `work_id` to `POST /v1/environments/{environment_id}/work/{work_id}/stop`, calling that from outside the worker host with the organization API key. On a cloud platform, other credentials replace these two keys.